**Configuration-Driven Hooks (Pattern 10)**

Configuration-Driven Hooks is Pattern 10 among the common hook patterns documented by the hook-development skill of the plugin-dev toolkit, found in Anthropic's claude-plugins-official GitHub repository. The pattern covers Claude Code hook scripts whose behavior is controlled by a JSON configuration file. In the example, the script stores the file's location in a variable and then reads its settings from there:

```bash
CONFIG_FILE="$CLAUDE_PROJECT_DIR/.claude/my-plugin.local.json"
```

The values in that file decide whether the example hook's check runs and what size limit it applies.